A bookkeeper for a landscaping firm expects to keep changing her job-tracking app as the business grows. Her fear is a quiet one: she adds a feature in spring and discovers in autumn that the change wiped part of the records. She also dislikes being tied to one supplier.

Caffeine's listing in the Claude marketplace speaks to both points. Caffeine is an AI app builder that deploys apps onto the Internet Computer (ICP), and it claims that "every upgrade is checked so a change can't silently lose your data." The listing calls the result "tamperproof serverless software with safe upgrades and no vendor lock-in" and adds that "your software and data stay yours." By Caffeine's account, each revision she makes to her app passes through that check on upgrades.